**Q: Show me the shape of a "send one message and wait for the reply" function. Python SDK, Claude Managed Agents, session has async tools.**

Anthropic's example calls it `run_turn(text)`, and it works in three steps. First it puts the ID of every existing `session.status_idle` event into `seen`, the set of handled event IDs, so an old idle can't end the new turn. Next it sends the message:

```python
def run_turn(text: str) -> None:
    message = {"type": "user.message", "content": [{"type": "text", "text": text}]}
    for event in client.beta.sessions.events.list(session.id, types=["session.status_idle"]):
        seen.add(event.id)
    client.beta.sessions.events.send(session.id, events=[message])
    # then read history and stream, reconnecting, until the turn ends
```

Last, it reads events until the turn is over. Two limits apply: run only one turn at a time, and use the function only on a session that the same process created.